A parser shared between the two endpoints of Claude's beta Usage and Cost Analytics API has to switch on the metrics field, which is `usage` on the usage endpoint and `cost` on the cost endpoint. The other parts keep their names. The period is always in `starting_at` and `ending_at`. The dimensions are always together in one object that includes ungrouped ones as `null`, so a request grouped only by `model` still shows `"workspace_id": null` and `"api_key_id": null`. That object is `group`.